**"Permission set by your admin" in Claude Desktop**

A Claude for Government member may notice that a connector tool asks for approval on each use in Claude Desktop, offers no way to approve it permanently, and has a locked permission control that displays **Permission set by your admin** on hover. The tool still works once approved. This behavior comes from an administrator listing that MCP tool and switching it on in the connector's **Tool policy**. It doesn't apply to a switched-on tool bearing the **Widget tool** badge, which is handled as if unlisted.